When a problem with running Claude on GitHub pull requests or issues has no matching FAQ entry, two resources are suggested: the project's GitHub Issues, which users should check, and its example workflows, which users should review. Both links point to the anthropics/claude-code-action repository. This direction closes the FAQ for Claude Code Action, under the heading "Getting Help".